Before his team adopts a new Claude add-on for their search work, Marco, a network administrator at a regional publisher, keeps a simple inventory of which outside addresses each tool talks to. He needs those addresses for Elastic's add-on.

The Elastic plugin for Claude includes two MCP servers, and its marketplace listing on claude.com names the address that each one connects to. The server called "Elastic" connects to mcp.elastic.co. The second, called "Elastic Docs", connects to www.elastic.co. Marco can record both in his inventory, one line per server. These two servers are one part of the plugin, which also bundles skills and a telemetry mod for building with the Elastic stack. The listing, with its "Add to Claude" link, is at https://claude.com/marketplace/plugins/elastic.